**Reading the `details` of an undecryptable-skill error**

A client handling the `skill_read_blocked_undecryptable` error (HTTP status 409) from the Claude platform's Skills API will find the error code inside the error's `details` field, as `error_code: "skill_read_blocked_undecryptable"`. The object that fills `details` and holds this value has the type name `SkillReadBlockedUndecryptableErrorDetails` in the Skills API reference.

```
details: SkillReadBlockedUndecryptableErrorDetails
  error_code: "skill_read_blocked_undecryptable"
```